A team that has stayed on a 4-series Claude model can check its model ID against this list to see whether tool input can reach the client without server-side buffering:

- `claude-haiku-4-5-20251001`
- `claude-opus-4-5-20251101`
- `claude-sonnet-4-6`
- `claude-opus-4-6`
- `claude-opus-4-7`
- `claude-opus-4-8`

Each of these supports fine-grained tool streaming on the Claude API, where the input arrives during generation and is not validated as JSON first.